**Which options count as a credential in the Anthropic Go SDK, and can I pass a second one as a fallback?**

In Go SDK v2 (API version `2026-10-21`) there are five: `option.WithAPIKey`, `option.WithAuthToken`, `option.WithConfig`, `option.WithProfile` and `option.WithFederationTokenProvider`. There is no fallback arrangement, because giving two of them to `anthropic.NewClient` is an error. `NewClient` has no error return value, so construction looks successful and the error appears on every request that client makes.

```go
// v2: every request from this client fails
client := anthropic.NewClient(
	option.WithAPIKey(apiKey),
	option.WithProfile("work"),
)

// Pass only the one you want
client := anthropic.NewClient(option.WithAPIKey(apiKey))
```

In v1, the first client sent the API key and logged a warning.